**Q: I assumed the Anthropic Terraform provider always needs an `ant auth login` session or an Anthropic key. Is that how it authenticates on AWS and Bedrock too?**

It authenticates differently there. On Claude Platform on AWS (`platform = "aws"`) and on Claude Managed Agents on Amazon Bedrock (`platform = "bedrock"`), the provider signs its requests with AWS credentials. Those come from the default AWS credential provider chain, or from a named AWS profile if you set `aws_profile` in the provider block:

```hcl
provider "anthropic" {
  platform       = "bedrock"
  aws_region     = "us-east-1"
  aws_account_id = "123456789012"
  aws_profile    = "research"
}
```

Note the argument name. `aws_profile` is the one for AWS profiles, while the separate `profile` argument isn't available with `platform = "bedrock"`. On either platform, the credentials must belong to the account in `aws_account_id`.